**Since self-hosting puts the memory files on my machine, I figure my disk is now the master copy and the Console is out of the picture. Right?**

No. With a self-hosted Claude Managed Agents environment, the memory store on Anthropic's side is still the source of truth. The directory on your machine is a working copy that the SDK worker (`EnvironmentWorker` in Python, TypeScript or Go) downloads for the session, syncs, and removes when the session ends.

Memory versions, redaction, and viewing or editing memories in the Console all behave as they do for cloud sessions. You can also watch the agent's memory activity in the session's event stream, where its reads and writes show up as ordinary tool events.